A chief of staff at a fast-growing startup sees developers getting a lot from AI while the sales and marketing staff barely touch it. She wants an example of a company that spread the benefit beyond engineering.

Gradial, the marketing execution startup in Anthropic's case study, did so internally. Claude Code shifted how Gradial's engineering team works, and Cowork brought that same capability to the rest of the organization. The company's sales and marketing teams adopted Claude for everything from understanding product issues to tracking a rapidly growing customer base. This internal use is separate from Claude's role inside Gradial's product. Co-founder and CEO Doug Tallmadge said: "When you're scaling as fast as we are, having that kind of capability across every team is a force multiplier."